In the access tier summary of the Anthropic Cyber Defender Program Requirements (version 1.0, effective November 16, 2026), Red Team Access and Specialized Access carry matching control lists for Constrained Offerings. Each tier calls for customer data kept separate, vulnerability management, misuse logging and monitoring, a fallback if model access is suspended, a pen test before general availability, a written threat model, and a formal review with any added written requirements from Anthropic. The one difference is the review's subject, which is productizing with that tier's own capability. The full requirements still apply beyond this summary.